**Automatic or opt-in: sorting the mid-run behaviors of the Go tool runner**

Several things can happen in the middle of a run of `BetaToolRunner`, the beta component in Anthropic's Go SDK that loops between Claude and an application's tools. Some take no code at all. Others take a method call together with an entry in `Betas`.

| Situation | What the developer writes | Entry in `Betas` |
|---|---|---|
| A response stops with `pause_turn` | Nothing | |
| `max_tokens` cuts off a tool call | Nothing | |
| A tool should be added | `AddTools(tool)` | `anthropic.AnthropicBetaInlineTools2026_09_15` |
| A tool should be dropped | `RemoveTools(tool)` | `anthropic.AnthropicBetaInlineTools2026_09_15` |
| History should become a summary | `CompactBeforeNextTurn(anthropic.BetaCompactionConfigUnionParam{})` | `anthropic.AnthropicBetaCompact2026_09_04` |

The first two rows describe built-in handling. After a `pause_turn` the runner resumes on its own. When a tool call has been truncated by `max_tokens`, the runner does not execute it.

The last three rows are opt-in. Adding and removing tools share the inline-tools beta, so a single constant covers both directions. Compaction, which swaps the conversation history for a summary, has a separate beta with a different date in its name: `2026_09_04`, against `2026_09_15` for inline tools.

Consider an inventory assistant that gains a reorder tool partway through a run and later condenses its history. That program calls `AddTools` and `CompactBeforeNextTurn`, so its `Betas` needs both constants. It needs no branch for paused turns or truncated tool calls, since the runner covers those cases.